**Q: When someone asks for "last week," that's just the trailing seven days, isn't it?**

Not under the convention in Anthropic's warehouse skill skeleton, the placeholder outline of its data warehouse skill published June 3, 2026. There, "last week/month" means the last *complete* calendar week or month, not the trailing 7 or 30 days. The rule sits in a block that tells Claude to decide date windows and timezone before querying. That block also covers the convention for an as-of date versus trailing-N days, and the default timezone, with an exception for certain reporting rollups; the specifics of both are placeholders. On freshness lag, it warns that some tables settle late, so Claude should anchor on `MAX(date)` rather than "yesterday".